For a general idea of how fast a Claude model is, a developer can look at how long it takes to process a prompt and generate its response, leaving the rates of input and output tokens per second out of consideration. On the Claude API, the name for this measurement is baseline latency, and it serves as a broad indicator of model speed.